**I'm new to this. Our connected analytics platform returns a "closest model" for a household. What does that mean in the Claude for Financial Advisors plugin, and is it a verdict on the household's allocation?**

It is not a verdict. Under the platform-analytics rules in Anthropic's Claude for Financial Advisors plugin, the closest-model match belongs to the platform: it is the model that the platform finds nearest to the portfolio's equity split. Claude is told to report it plainly as the platform's nearest match. It is never to be framed as a judgment that the household's split is right or wrong. The plugin's README leaves judgment, recommendations and advice to the advisor.